When agents and people run a team's software on real devices, those runs can be gathered into a shared record showing how the software actually behaves. Revyl's Claude marketplace listing says this is how its record is built, and it gives the record the name Revyl Atlas. The description of Atlas as shared across a team is Revyl's own.